**Step 0 of tres-report-create: clarifying scope**

Step 0 of the tres-report-create skill, from the TRES Finance plugin for Claude Code, is mandatory before any export is triggered. The report type is required. When a report needs a date range and the user gave none, Claude is told to ask. Currency defaults to `"usd"` unless the user says otherwise. An analysis goal matters only if the user wants the data analyzed rather than just the file, and it defaults to a general summary of totals, top items and trends.